A flattened row reading `Sample_A,2500000,(cell/mL),95.2` draws its four values from a single entry of the `measurement-document[]` array in ASM JSON. The `sample_id` column comes from `sample-identifier`, `viable_cell_density` from `viable-cell-density.value`, `viable_cell_density_unit` from `viable-cell-density.unit`, and `viability_percent` from `viability.value`. These correspondences form the measurement part of the hierarchy-to-columns map in the flattening guide of the instrument-data-to-allotrope skill, which belongs to the Bio-Research plugin in Anthropic's knowledge-work-plugins repository.